**If two model versions pass the same share of tasks, there's no reason to switch, right? I'm still running Claude Opus 4.7.**

An equal pass rate can still come with a different bill. On Anthropic's 478-problem subset of SWE-bench Pro, a coding benchmark, Claude Opus 4.8 solved the same share of tasks as Claude Opus 4.7 and cost 14% less per solved task. Both models ran at their shipped defaults, and costs were priced as a customer is billed. Each model had only one run, carried out between August 17 and 19, 2026, in the same harness and organization. For your decision, compare cost per completed task on your own workload as well as the pass rate.